To find out "Which subscriptions am I paying for?" from linked bank accounts, a Claude user has three ways to ask: in an ordinary chat, by selecting a suggested question, or by typing on the Personal Finance page. That page also gives an overview, with widgets for subscriptions, upcoming bills, cash flow, spending, accounts, and brief insights written by Claude. The layout is adjustable, since the user can reorder, remove, edit, or add widgets. This is part of Personal Finance, a US-only beta for Pro, Max, and Ultra plans.